**Q: No key appears anywhere in this Java project, yet its Claude calls authenticate fine. Where are the credentials coming from?**

Look at how the client is created. If you find the line below, the Anthropic Java SDK is resolving credentials from the environment:

```java
AnthropicClient client = AnthropicOkHttpClient.fromEnv();
```

`fromEnv()` can find them in three places:

- the environment variable `ANTHROPIC_API_KEY`
- the environment variable `ANTHROPIC_AUTH_TOKEN`
- a profile that was created by running `ant auth login`

Check both variables on the machine where the code runs. If neither is set, see whether someone has logged in with `ant auth login`, since that profile is enough for `fromEnv()` to work with. Keeping the key out of the code like this is the preferred setup for local development against the Claude API.